Unblocked, a context plugin listed on the Claude marketplace, works with five named coding tools over MCP (the Model Context Protocol): Claude Code, Cursor, Windsurf, GitHub Copilot and Codex. MCP is not the only route. The listing also says that Unblocked can be used through the Unblocked CLI, its command-line interface, and through the Unblocked API.